**Who owns what: `inventory-planner` and `ap-processor` inside `restock`**

The `restock` skill in Anthropic's Small Business plugin chains two skills so that a reorder ends up recorded. Without a record, a bill that arrives six weeks after the order cannot be checked for price or quantity, even though the reorder was figured out, drafted and emailed. The two skills have separate jobs.

| | `inventory-planner` | `ap-processor` |
|---|---|---|
| Job in the chain | Decides what to buy | Stages what it will cost |
| Takes in | Sales history and stock on hand from Shopify, Square, NetSuite, or an uploaded CSV of both | Vendor, PO number, total, expected date, and the account, class and job coding |
| Produces | 7-day and 28-day velocity per item, conservative stockout dates, a sized 60-day reorder with dollar costs, a separate slow-mover list | A coded memo filed against the vendor |
| Relation to the purchase order (PO) | Keeps the approved PO: vendor, line items, quantities, prices, expected date | Takes the coded memo, not the PO |

The calculations sit wholly with `inventory-planner`. It owns the two velocity windows, distortion handling, the lead-time comparison and the seasonality rule, and `restock` instructs Claude not to redo that math.

The bookkeeping boundary is equally firm. According to `restock`, `ap-processor` does not create purchase orders in the ledger. It reads them when a bill arrives, in order to run the three-way match, which compares the bill against the PO against the receiving ticket. What it needs from a restock is a coded record placed where that match will look, so that the price and quantity on the later bill can be checked against what the owner approved.